The cold-start-interview skill of the `product-legal` plugin, in Anthropic's claude-for-legal repository, tells Claude to "Assume the answer exists somewhere." A company description, playbook, escalation matrix, style guide, handbook, jurisdiction list or matter portfolio is probably already written down, so Claude is to prompt for a link or a paste before asking the user to type it from memory. For anything longer than a sentence, the default ask is "Paste a link or a doc, or give me the short version."